**Which permission mode holds out against a mod**

Consider a Claude Code session with no managed settings, no `managed-mcp.json` file, and no Team or Enterprise `/login` as its credential. An installed mod's approval can then take a call past the classifier check of auto mode. It can also clear a call in `dontAsk` mode when the mode itself is the only thing that would deny it. File edits, shell commands that write, and other calls that aren't read-only remain beyond the mod's approval in plan mode.